Anyone looking for the SOC 2 Type 2 report or the ISO 27001 certificate while reading up on Claude Code's security can find them, along with other resources, at trust.anthropic.com. That site is the Anthropic Trust Center. It also offers more information on Anthropic's security program, which is the program that the development of Claude Code follows.